**Walkthrough: action-first domain matching in the Common Room roi-attribution skill**

Path A of the roi-attribution skill, part of the partner-built Common Room plugin for Claude, starts from rep actions and asks which of the companies involved later opened Salesforce opportunities.

**Size the slice.** Claude calls `commonroom_query_analytics` with `metrics: ["actions"]`, no `groupBy`, and the slice's filters: `personaIds` or `memberIds`, `segmentIds` for a play (a play is a segment), and `repMetrics`. Limiting to destinations takes `repMetrics: ["recordsAddedToSep"]` with `sepDestinations`.

**Fetch rows.** Up to about 150 actions (6 pages) are read with `groupBy: ["action"]` and `limit` 25, since larger pages exceed the response size, following `cursor` to the end. A bigger slice is narrowed, and the user hears what was left out.

**Clean domains.** Each domain is lowercased and stripped of scheme, `www.` and path (`acme.com/legal` becomes `acme.com`), and free-mail domains are dropped. The company `domain` is the match key. The `contactEmail` domain is used only when `domain` is null, and such matches are labelled weak.

**Match accounts.** `list_objects` with objectType `Object` and the Account `cot_` id (its object type id) takes `stringListFilter any` on the domain field, at most 50 domains per call, plus a nested Opportunity group:

```
{"type":"and","target":"Object","objectConfigId":"<opp cot>","targetAssocPaths":null,"clauses":[type/stage filters, created after window start]}
```

A second query returns those accounts' opportunities created after the window start, using a nested Account group on the matched domains.

**Label.** An opportunity is *sourced* if a successful sourced action on the domain came before its creation and within the lookback, and *influenced* if any action came before close. Otherwise it is not attributed. These labels are account-level: the rep acted on the company, though not necessarily on the opportunity's contacts.